**Where does the estate-and-tax-brief skill get estate plan and tax data?**

Both come from the estate platform, which the skill names as Wealth.com. The estate-and-tax-brief skill, part of Anthropic's Claude for Financial Advisors plugin, pulls three things about the estate plan: its structure, the signed status of each document, and the balance sheet. On the tax side it pulls the prior-year tax look-back together with that year's tax constants. The estate plan and the tax look-back are fetched as two separate reads, even though Wealth.com serves both. The plugin itself holds no client data, so Claude pulls this information from the connected system when an advisor runs the skill.